The treasurer of a community sports club keeps membership payments in an Excel workbook and exports event sign-ups as a CSV file. The club has no database server, and she wonders whether a data analysis tool built around company warehouses is of any use to her.

A warehouse is optional for the Data plugin, a data analysis plugin in the Claude plugin marketplace. When no connection exists, the plugin accepts data in two ways: a user can paste SQL results, or upload CSV or Excel files for analysis. The treasurer can upload her workbook and her CSV export as they are. Someone who runs queries elsewhere can paste the results instead. Connecting a warehouse such as Snowflake, Databricks or BigQuery is what lets Claude query the data directly.